A new hire at a catering company inherits a to-do list with two items: have Claude draft menus from ingredient lists, and pull a report on how much the organization uses the API. Her notes say only "get a key", and she isn't sure that one will cover both.

On Claude Platform, an API key is a secret that you create and send with each request. Two kinds exist, each named for its main job:

| Key | Works with |
| --- | --- |
| Developer API key | APIs that call Claude, such as Messages, Files, and Managed Agents |
| Admin API key | APIs that manage and report on an organization, such as the Admin API and the Compliance API |

Menu drafting matches the Developer API key, and organization reporting matches the Admin API key. An Admin API key can't call Claude.